A sales director at a small software company wants to ask Claude about her team's deals without copying records into the chat by hand. Her team keeps its sales data in Close, a CRM (customer relationship management) system.

The Claude marketplace has a listing named Close that addresses this. Its description reads: "Connect Claude to Close CRM to securely access and act on your sales data." The connection therefore covers two things: Claude can access the data in Close, and it can act on it. The listing has an "Add to Claude" button for making the connection. It works through the Close MCP server, where MCP stands for Model Context Protocol. Reading follows her Close permissions, and writing is an optional choice that she makes during setup.